**The Enterprise Frontier Safeguards card without a Transcript setting**

The **Enterprise Frontier Safeguards** card is selected on a Claude Platform workspace's Data retention page in the Claude Console. With that card selected, look for **Safety Case and Transcript storage**, the setting where you choose the customer-owned bucket that receives the workspace's Transcripts and Safety Cases. If the page doesn't show the setting while the card is selected, contact your Anthropic account team. Enterprise Frontier Safeguards (EFS) is in beta.